The maintainer of an open-source bug-triage bot has to give co-maintainers an estimate before touching the main branch. Their plan is to search the repository by hand for every model setting that Claude Opus 5.6 might refuse.

Claude can do the survey instead, using a `/claude-api` prompt that asks for a report and leaves the files alone:

```text
/claude-api list what breaks moving to claude-opus-5-6. Don’t edit code.
```

The result is a list of what would break, which suits an estimate or a review discussion. Once the co-maintainers agree, a second prompt has Claude carry out the migration of the project:

```text
/claude-api migrate this project to claude-opus-5-6
```

Running the read-only prompt first is useful because changing only the model ID can make working Messages API requests return 400 errors on Claude Opus 5.6.